The Spend Limits API for Claude Enterprise offers no server-side filter on how near a member is to their cap. Rows from `GET /v1/organizations/spend_limits/effective` return the cap as `amount` and spend so far as `period_to_date_spend`, and the caller does the comparison. For every member whose cap is positive, divide `period_to_date_spend` by `amount` and flag the member if the result meets or exceeds your threshold. A threshold of 80 percent is one example; the value is yours to choose.